**Running scheduled Claude Code work while your machine is off**

One Claude Code scheduling option keeps running with your computer shut down and no session open, and a restart doesn't remove it. In exchange, it sees a fresh clone instead of your local files, and it can't fire more often than once every 1 hour. You configure connectors for each task to give it MCP servers, and Auto mode is its default for permission prompts. This option is the cloud scheduled task, which is Anthropic-managed by default.